Tasting notes for a craft brewery's taproom menu come from Claude, through a hand-rolled HTTP wrapper that a developer keeps in a shared C# class library. He is tired of maintaining it and wonders whether a ready-made client would work in a library that targets .NET Standard 2.0.

It would. The Anthropic C# SDK gives .NET applications written in C# access to the Claude API, and it requires .NET Standard 2.0 or later, which is exactly what his library targets. The SDK also comes with `IChatClient` integration.

He adds it with `dotnet add package Anthropic`, making sure the version is 10 or later, since 3.X and below were a community-built client. The wrapper then gives way to a client object:

```csharp
using Anthropic;

AnthropicClient client = new();
```